An IT help-desk bot gathers printer drivers from manufacturer sites. Files land in a shared temp folder, and Claude also has a shell tool on the same machine that could open or execute them.

Pages influence Claude's next action, so downloads made through the browser toolset (beta, Python and TypeScript SDKs) need their own confined location. Set up the directory passed to the file policy as `download_dir` (TypeScript: `downloadDir`) this way:

- Create it yourself with mode `0700`.
- Mount it `noexec,nosuid,nodev`.
- Keep it out of reach of other tools that Claude can call, such as a shell or a file tool.
- Don't read a downloaded file into the conversation, or run it, until a person decides to.

For this bot, a technician chooses whether an installer gets opened. The directory also can't be an upload root, sit inside one, or contain one, or the file policy raises a configuration error.